**Yesterday Claude built my deck immediately, but today it came back with questions and an outline instead. Did something break?**

Nothing is broken; the difference comes from how much you gave it. In Claude Slides, a request packed with information may lead Claude to start building straight away. A shorter request may lead it to ask a few questions first, or to share a brief outline for you to react to before any slides are made. If you get questions or an outline, answer or correct them and the build continues from there. If you would rather skip that step, include more detail and material in your first message.